**Am I stuck waiting until the end of a run to hear from my agent? I believed a system message on the Claude API was only for setup at the very start.**

A system message can also serve as a reminder during the run. When a Claude agent keeps calling tools without saying anything, your application can send a turn-scoped system message, meaning a system message whose scope is a turn, that asks Claude for a progress update.

Anthropic demonstrates the pattern in a thinking example for Claude Platform titled "Reminding a quiet agent to send progress updates." The application counts the silent tool-calling steps and then sends the turn-scoped system message requesting an update.